**Q: I work in product marketing, so I figured OpusClip's Claude Code call analysis only helps sales managers. Does anyone else benefit?**

Several other teams do. Anthropic's case study says feature requests surface with exact customer quotes and deal sizes attached, automatically mapped to Linear tickets. Product marketing receives competitive intelligence from calls it was never on. The BDR (business development representative) team gets ICP (ideal customer profile) patterns distilled from conversations it didn't have. Franz-Josef Schrepf, Head of Enterprise Revenue and Partnerships, described his own output this way: "Claude will feed back the top 10 decisions I need to make this week, flag topics for my 1-on-1s with team members, and surface cross-functional updates."